**Where an Office user's Claude conversations are kept**

A user's past conversations, the skills they uploaded, their connector registrations, and the credentials that keep them signed in all sit on their own computer. Office runs add-ins inside an embedded browser called a webview, and that webview's browser storage is where Claude for M365 writes this data. Part of it is still sent off the device during use of the add-in.